**Chat Migration tag, Zoom Team Chat API: POST operations**

Chat Migration is a tag (operation group) of the Zoom Team Chat API whose paths begin with `/chat/migration/`. Five of its operations use POST. In the order below they migrate channel members, chat message reactions, chat messages, a chat channel, and 1:1 conversation or channel operations. The Zoom plugin in anthropics/knowledge-work-plugins lists them in `team-chat.md`.

```
POST /chat/migration/channels/{channelId}/members  MigrateChannelMembers
POST /chat/migration/emoji_reactions               MigrateChatMessageReactions
POST /chat/migration/messages                      MigrateChatMessages
POST /chat/migration/users/{identifier}/channels   MigrateAChatChannel
POST /chat/migration/users/{identifier}/events     Migrate1:1ConversationOrChannelOperations
```